**Q: Signing in to the MCP Registry through GitHub. Required format for the server name?**

With GitHub-based authentication, the server's name in `server.json` must have the form `io.github.username/*` for a personal account or `io.github.orgname/*` for an organization. The `*` stands for the part of the name you choose. A GitHub user called alice who publishes a weather server would name it like this:

```text
io.github.alice/weather-server
```

The format is mandatory. The two forms differ in who can use them: the personal form is always granted by GitHub authentication, while the organization form is granted only to Owners of that organization. The official MCP Registry is in preview, so breaking changes may occur before general availability.